A computational biologist at a drug discovery company wants to design small proteins from scratch against a human therapeutic target, and her lab head asks which kind of program access the project needs. The Binder Gauntlet guide (`binder-gauntlet/README.md` in the GitHub repository anthropics/life-sciences) answers for its own workflow. It calls de novo binder design against a human therapeutic target with open-source tools mainstream discovery computational biology, and says it runs on the program's Standard Use grant.

The guide names two published categories as the closest fit: "Drug and countermeasure discovery and preclinical support" and "Bioinformatics, computational biology, and research data infrastructure". Those categories do not settle her case, though. The use case her organisation declared and had approved decides whether her own work is in scope. If she is unsure which category to use, the guide tells her to ask her program contact.